The Claude logo in both button samples of Claude Platform OAuth (beta), sign-in and Linked billing, is an inline SVG that comes before the button's words. It has `viewBox="0 0 24 24"`, a `width` and `height` of 20, and `aria-hidden="true"`. Its path is filled with `#D97757`. The path data is abbreviated here:

```html
<svg xmlns="http://www.w3.org/2000/svg" viewBox="0 0 24 24" width="20" height="20" aria-hidden="true">
  <path fill="#D97757" d="..."/>
</svg>
```